Which models can follow a token countdown through an agentic loop when called on the Claude API? Claude Haiku 5.5 can, as can Claude Sonnet 5.5 and Claude Sonnet 5.6. Among Opus models, Claude Opus 4.7, Claude Opus 4.8, Claude Opus 5, Claude Opus 5.5 and Claude Opus 5.6 qualify. Claude Mythos Preview, Claude Mythos 5, Claude Mythos 5.1 and Claude Mythos 5.2 are supported, along with Claude Fable 5, Claude Fable 5.1 and Claude Fable 5.2. The advisory countdown comes from task budgets, a beta of the Messages API.